Listing the environment variables of a museum's audio-guide script writer, which runs in an Amazon EKS pod, turns up `AWS_WEB_IDENTITY_TOKEN_FILE`. The developer plans to hand that file to the Claude API as proof of identity.

That file holds the wrong token. With Workload Identity Federation (WIF), a pod exchanges a signed identity token for Claude API access, and that token must be addressed to `https://api.anthropic.com`. The one at `AWS_WEB_IDENTITY_TOKEN_FILE` is injected by IAM roles for service accounts (IRSA). It carries `aud: sts.amazonaws.com` and is meant for AWS role assumption and AWS API calls.

The fix is a second token with the Anthropic audience, projected through a volume and mounted at its own dedicated path:

```yaml
volumes:
  - name: anthropic-token
    projected:
      sources:
        - serviceAccountToken:
            audience: https://api.anthropic.com
            expirationSeconds: 600
            path: token
```

Mounted at `/var/run/secrets/anthropic.com`, this volume gives `ANTHROPIC_IDENTITY_TOKEN_FILE` the value `/var/run/secrets/anthropic.com/token`.